**Telling the egress gateway settings where the Kubernetes API lives**

An operator who enables the egress gateway for self-hosted Claude Managed Agents on Kubernetes has to enter the API endpoint's address in `cma-values.yaml`, and sometimes its port. First check whether Amazon VPC CNI enforces network policy. If it doesn't, copy the addresses from `kubectl get endpoints kubernetes -n default` into `egress.gateway.apiServerCIDRs`, and set `egress.gateway.apiServerPort` when the printed port isn't 443. If it does, keep `apiServerPort` at `443`, and in addition to those addresses put the `CLUSTER-IP` from `kubectl get service kubernetes -n default` into `apiServerCIDRs` with a `/32` suffix.